The claude-md-improver skill's quality criteria, part of the CLAUDE.md Management plugin, set out a six-step process for assessing a CLAUDE.md file:

1. Read the file completely.
2. Cross-reference it with the actual codebase.
3. Score each criterion of the rubric.
4. Calculate the total and assign a grade.
5. List the specific issues found.
6. Propose concrete improvements.